**Three checks for a missing Zoom token**

Server-side exchange, `state` validation and storage location are the three places to look when a Zoom OAuth flow returns to the app but leaves it without a token. A developer verifies that the callback route really exchanges `code` on the server, that `state` gets validated and has not expired, and that the token is saved where the UI expects it (session, database, or local storage for a demo). The Zoom plugin's Team Chat troubleshooting guide, partner-built and held in Anthropic's knowledge-work-plugins repository, titles this case "Callback succeeds but app still has no token".